**Putting the user's question into the runner**

*New to the SDK:* Where does my actual prompt go when I use the Go tool runner? I expected to pass a plain string when I start it.

*Answer:* The prompt is the opening user turn in `Messages`, and it is built from helpers rather than passed as a bare string. The Anthropic Go SDK's tool runner is a beta feature, so use the helpers with `Beta` in their names:

```go
Messages: []anthropic.BetaMessageParam{
    anthropic.NewBetaUserMessage(anthropic.NewBetaTextBlock("What's the weather in Paris?")),
},
```

Read it from the inside out. `NewBetaTextBlock` wraps the text, `NewBetaUserMessage` makes it a user turn, and the slice type is `[]anthropic.BetaMessageParam`. The field belongs inside `anthropic.BetaMessageNewParams`, which is nested in the `anthropic.BetaToolRunnerParams` given to `client.Beta.Messages.NewToolRunner`.